Running the test suite of the Anthropic SDK for TypeScript takes more than `pnpm run test`, because most tests need a mock server set up against the OpenAPI spec. In anthropics/anthropic-sdk-typescript, the command that starts it is:

```sh
$ ./scripts/mock
```

The contributing guide's link for this setup leads to steady, hosted at github.com/dgellow/steady.